A developer of a recipe-import app wants Claude API calls to finish sooner and has a dozen ideas to compare on her eval, a fixed set of scored test tasks. Her manager asks what the testing will cost, and nothing has run yet.

This comparison is a measured latency search, and its first price comes from numbers she already has. She looks up the current Claude model lineup and pricing, then applies those prices to token counts from her logs or her code. She gives the result as a range and labels it an estimate, since nothing has been measured.

The first thing to run is the baseline, meaning the current setup. After that run, she replaces the estimated baseline price with its measured cost per request.